**Comparison: refused, failed or tolerated in Claude Managed Agents**

When something does not fit, Claude Managed Agents (beta) responds differently depending on the feature. The two workflow rows below apply to sessions whose agent has dynamic workflows turned on.

| Situation | What happens |
| --- | --- |
| `system.message` sent with an unsupported primary model | Rejected with `model_does_not_support_mid_conversation_system` |
| Server refuses a workflow start | `workflow_run.error` on the stream |
| Workflow run ends in error | `workflow_run.error`, then `workflow_run.status_ended` |
| MCP server offers only SSE | Works through an automatic fallback |

**The system event.** `system.message` appends privileged system-level context covering its accompanying turn and all subsequent ones. Acceptance depends on the session's primary model, and on a model without support the API rejects the event.

**The two workflow cases.** One event type serves both, and it includes `error` and `workflow_run_id`. With no run created, the ID is `null`: Ruby shows `nil`, Python `None`, Go `""` and Java `Optional.empty()`. When an existing run ends in error, the error event carries that same error and precedes the ended event. A consumer that closes its record on the first of the two would miss the second.

**The MCP case.** Managed Agents connects to remote MCP servers that expose an HTTP endpoint, and to private ones through MCP tunnels. Streamable HTTP is the transport a server should support. SSE is deprecated, yet a server with nothing else continues to work.